Seeing only the direct children of a path in a memory store takes the value `1`. Anything deeper is then grouped into items whose `type` is "memory_prefix", the only other `type` being "memory". With the default value `0`, all memories below `path_prefix` are listed. The setting that takes these numbers is `depth`, on the Anthropic Terraform provider's `anthropic_beta_memories` data source.

```hcl
data "anthropic_beta_memories" "children" {
  memory_store_id = "memstore_..."
  path_prefix     = "/notes/"
  depth           = 1
}
```